**Ending plugin server sign-ins when resetting a Mac**

To leave no active plugin server sign-ins behind when resetting Claude Desktop on third-party (3P) on macOS, ask the user to disconnect every server first. Revoking access at each server's authorization server is the alternative. The step is needed because sign-ins made outside **Code** survive the deletion of the application-data directory: they remain stored in the login keychain.